# Background Bash commands in Claude Code

Some shell commands take long enough that waiting for them would stall a conversation. Claude Code can run such Bash commands in the background. A backgrounded command runs asynchronously, and Claude Code hands back a background task ID immediately instead of waiting for the process to finish. Each ID is unique, and it serves to track the task and to retrieve what the task printed. While the process keeps executing, Claude Code remains free to answer new prompts.

## Where the output goes

The output of a background task is written to a file. When Claude needs to see it, Claude retrieves it with the Read tool. The amount of output is capped: once a task's output exceeds 5GB, Claude Code terminates the task automatically and writes a note to stderr that explains the reason.

## Two ways to start

You can decide in advance and say so in your prompt, for example by asking Claude Code to start the development server in the background. You can also decide after the fact: when a regular Bash tool invocation is already running, press `Ctrl+B` to move it to the background. Inside tmux, one press is not enough. Because of tmux's prefix key, tmux users must press `Ctrl+B` twice.

## Typical candidates

Commands that people commonly background in Claude Code fall into five groups:

* Build tools, such as webpack, vite and make
* Package managers, such as npm, yarn and pnpm
* Test runners, such as jest and pytest
* Development servers
* Long-running processes, such as docker and terraform